**Q: There's a typo in an older version of a memory in my Claude memory store. Can I go back and edit that version in place?**

No. In the Claude API's beta memory stores, a memory version (one entry in a memory's history, recording a single change and its author) is fixed once written. Redaction is the only thing that can alter it afterward.

Changing the memory again won't rewrite the old entry either, since every change adds one new version to the history. Redaction isn't a way to edit text: when you retrieve a redacted version, `content`, `path`, `content_size_bytes`, and `content_sha256` come back as `null`.